**Getting the Go version of the async tool loop**

You write Go and want a loop for Claude's async tools, where the application answers a slow Messages API tool call right away and delivers the result later. Open the docs tutorial "Build an async tool loop" with this suffix on its URL:

```
?sdk_languages=go
```

Swapping `go` for `rust`, `ruby`, `php`, `java`, `csharp` or `typescript` gives the program in that language instead. The general form of the suffix is `?sdk_languages=<name>`, and it's meant for languages other than Python.